A side-by-side table of descriptor ranges for designs and reference proteins can mix two kinds of structure: on the back-tests page, a design's surface numbers come from a predicted complex and the references' from experimental ones. The report therefore has to say which structure columns are predicted and which experimental. Both sets of ranges are produced by running Part B of the `binder-gauntlet` skill on references and designs alike, as Anthropic's Binder Gauntlet back-tests page directs.